Mei restarts her team's Slack bot a dozen times a day while adjusting its replies. Her draft builds the analyst and its workspace from scratch at every launch, and she wants that repeated setup gone.

With Claude Managed Agents, an agent and its environment can be created once and referred to afterwards. The Claude Cookbook's Python Slack data analyst bot (April 8, 2026) does this to avoid re-provisioning on every restart. It identifies the agent by ID plus an integer version and the environment by ID, using values that `data_analyst_agent.ipynb` saved to `.env`:

```python
ANALYST_AGENT = {
    "id": os.environ["ANALYST_AGENT_ID"],
    "version": int(os.environ["ANALYST_AGENT_VERSION"]),
}
ANALYST_ENV_ID = os.environ["ANALYST_ENV_ID"]
```

The `int(...)` call turns the stored version into an integer. Each new session then points at both, passing `environment_id=ANALYST_ENV_ID` and `agent={"type": "agent", **ANALYST_AGENT}` to `client.beta.sessions.create`.